**Which setting-origin levels carry no identifier**

Four of the six settings levels reported for a Claude Tag Slack channel's model and reply mode carry identifiers: the channel, parent channel, grid channel and workspace levels. The remaining two have nested schemas with no attributes listed. In the public beta Anthropic Terraform provider's `anthropic_beta_claude_tag_slack_channels` data source, those two are `slack_default` and `default`, found under both `items.sources.reply_mode` and `items.sources.model`.

```text
items.sources.reply_mode.slack_default
items.sources.reply_mode.default
items.sources.model.slack_default
items.sources.model.default
```